**Can cost by model leave out deleted users without grouping by person?**

No. In the beta Usage and Cost Analytics API, a request grouped only by model cannot hide deleted users, and trying returns a 400 error. The request must contain `group_by[]=actor`, which can sit next to other dimensions. Once it does, the rows removed are those whose `actor` is a user with `deleted: true`, and nothing else: non-user identities and `actor: null` rows still appear. The parameter with this requirement and this scope is `exclude_deleted_users`.